**One key for everyone, or a key per person**

Aisha's weather-data server expects an API key in a request header. She would like to supply a single key herself, so that farmers adding her Claude connector have nothing to paste.

The Claude developer portal offers this choice for each request header on a listing. Selecting the **Anthropic holds one shared value** checkbox lets Aisha enter one value that every organization uses. Leaving it unchecked means each person who adds the connector enters their own value.

The checkbox can't be selected on a listing with a URL pattern, where each customer enters their own server URL matching a regular expression. Despite the checkbox's name, Anthropic never supplies the value: header values come only from the developer or from the people who add the connector.